A Claude API key pasted into an EC2 config file is how a used-camera marketplace currently generates condition summaries. The developer wonders whether the instance could instead prove who it is with the AWS role that it already has.

Workload Identity Federation does this. The workload calls the AWS STS `GetWebIdentityToken` API using its ambient AWS credentials, meaning the ones it already holds where it runs. STS returns an OIDC identity token signed by AWS, and that token asserts the caller's IAM identity. This AWS-signed token is the credential that gets exchanged for Claude API access.

Because the call relies on ambient credentials, one integration covers Lambda, EC2, ECS, and EKS. It needs setup first: outbound web identity federation enabled for the AWS account, `sts:GetWebIdentityToken` allowed on the role, and a federation issuer, service account, and federation rule created on the Anthropic side.